After a presenter ends a share, Yusuf's Windows archiving tool for a museum's online talks has to stop receiving images and free what it allocated. The Zoom plugin's example for the Zoom Video SDK, in `anthropics/knowledge-work-plugins`, does this in three steps. It calls `unSubscribe` with the delegate (the object that received frames) on the pipe from `pShareAction->getSharePipe()`, provided the pipe is not null. It then deletes the delegate and erases its entry from the tracking map.

```cpp
auto it = shareDataDelegates_.find(pShareAction);
if (it == shareDataDelegates_.end()) {
    return;
}

IZoomVideoSDKRawDataPipe* sharePipe = pShareAction->getSharePipe();
if (sharePipe) {
    sharePipe->unSubscribe(it->second);
}

delete it->second;
shareDataDelegates_.erase(it);
```

The delete and erase sit outside the null check, so Yusuf's cleanup still happens when no pipe is returned. The example runs this on `ZoomVideoSDKShareStatus_Stop`.